The aia-generation skill, part of the ai-governance-legal plugin in Anthropic's claude-for-legal GitHub repository, runs AI impact assessments and sets a quality bar for the risks it lists. Each risk must be "specific and tied to the design" of the system under review. This is the same standard used by the PIA skill, a PIA being the privacy review that asks whether personal data is handled lawfully. On quantity, the skill tells Claude to "Aim for 2-5 real risks, not 12 padded ones."